**50 to 200 workers in one step**

Between 50 and 200 separate Claude workers were started by a single step during the test runs of the Code Modernization plugin. Each worker handled one task, for example checking a rule or reading a module, then reported its result. The plugin calls these workers agents, and the step in question was `extract-rules`, its heaviest. A user gets notice beforehand: any fan-out step announces the number of agents it is about to start, and a big `extract-rules` run begins only after the command has asked.